Before Claude replaces data that already sits in a workbook, the user sees a warning. That warning exists so that existing data is not lost by accident. In Claude for Excel, the add-in that brings Claude into Excel for Pro, Max, Team, and Enterprise plans, this behavior is called overwrite protection.